**Does each follow-up message to my agent begin from a blank slate, or does something in Claude Managed Agents remember the earlier turns?**

The session remembers. In Claude Managed Agents (beta), a session is one instance of an agent inside an environment, and it maintains the conversation history across multiple interactions. A follow-up sent to the same session therefore continues the conversation that is already there.

Three resources are involved. You create the agent and the environment separately and in advance, and the session then references both by ID. Creating the session is how you get the agent to run. In Python, with `agent` and `environment` already created:

```python
session = client.beta.sessions.create(
    agent=agent.id,
    environment_id=environment.id,
)
```

On Amazon Bedrock, most standard session samples need changes.